A maintainer named Joaquín wants Claude to refactor a parser that needs nothing from the internet. He plans to switch off outside connections entirely and tell his co-maintainers that nothing whatsoever can leave the machine.

Half of his plan matches how Claude Code cloud sessions work. In Anthropic-hosted environments, the session's VM has limited network access by default, and that access can be disabled. Network access is controlled by the cloud environment, the saved configuration that every cloud session runs in. His promise goes too far, though. Claude Code can still talk to the Anthropic API when network access is disabled, and that channel may allow data to exit the VM. Joaquín can disable the network for the refactor, but he should tell his co-maintainers that the Anthropic API connection remains.